Workload authorization grants (beta) aren't available on Claude Models on Google Cloud (Anthropic managed), the version of the Claude API that Anthropic runs and that you reach through a Google Cloud project. The same holds for linked billing (beta) and for MCP tunnels. Don't confuse MCP tunnels with the MCP connector (beta), which this offering does support.